Two weeks after launch, an insurance broker's platform team notices that the address in the install connecting Claude to its claims database has a typo, and nothing flagged it during installation. The install is an MCP tunnel in Claude Enterprise. Its setup component saves the tunnel domain and the tunnel ID the first time it runs, and it has no way to check the domain.

When a troubleshooting fix points to a wrong domain or ID, the correction has three stages, done in order:

1. Edit the wrong value, without deploying it yet.
2. Get credentials for the correct tunnel, if they are needed.
3. Deploy the correct value, then test the tunnel with a tool call.

For a research preview tunnel in claude.ai, this procedure applies only on release 3.0.0 or later.